Thousands of interacting services in a distributed codebase meant a steep learning curve whenever engineers faced a large migration or unfamiliar code. This was one of the problems HubSpot had before it adopted Claude, as Anthropic's case study describes them. Manual work weighed on every group: migrations and maintenance consumed significant engineering hours, marketers had trouble keeping campaign context consistent, and personalized guidance from customer success managers stopped at the highest-priority accounts.